# Annotated Terminal Log: A New MacBook Gets Ready for Memory Stores

Ines is setting up a Mac to run a self-hosted worker for Claude Managed Agents (beta). The worker downloads memory stores into `/mnt/memory`, and macOS needs a link to provide that path. Her commands follow, with notes.

```bash
sudo mkdir -p /System/Volumes/Data/mnt/memory && sudo chown "$USER" /System/Volumes/Data/mnt/memory
```

*Note:* The worker's user must own `memory`. Ines will run the worker from her own account, so `"$USER"` is correct. Under a different account, she would type that account's name instead.

```bash
cat -et /etc/synthetic.conf
```

*Note:* The reply is `No such file or directory`. That is a green light, as empty output would be, because the append command below creates a missing file. Had the file existed with a last line lacking `$`, the line-end marker, she would first have run `echo | sudo tee -a /etc/synthetic.conf` to end that line.

```bash
printf 'mnt\tSystem/Volumes/Data/mnt\n' | sudo tee -a /etc/synthetic.conf
```

*Note:* The command prints the line it adds, which maps the name `mnt` to the directory holding `memory`. The two columns need a tab between them, and `\t` writes it. She runs this exactly once, since every run appends another line.

```bash
sudo /System/Library/Filesystems/apfs.fs/Contents/Resources/apfs.util -t
ls -ld /mnt /mnt/memory
```

*Note:* The `-t` option makes `apfs.util` create the link from the new line, with no restart. In the listing, line one ends with `/mnt -> System/Volumes/Data/mnt`, and line two names her user as the owner of `/mnt/memory`. With both confirmed, she starts the worker.